**I switched our Bedrock setup in Claude Desktop to `external-idp` and assumed it would find the models by itself and need no base URL. What am I missing?**

Both assumptions are wrong for this credential kind. `inferenceCredentialKind: "external-idp"`, added for third-party (3P) deployments in Claude Desktop v2.7032.0 (2026-09-22), has users sign in through your OpenID Connect identity provider and sends each user's token as the Bearer credential on every inference request. On the Bedrock provider, the token goes to a proxy that validates it. That has two consequences. First, `inferenceBedrockBaseUrl` is required. Second, there is no model discovery, so you must list the models yourself in `inferenceModels`. The sign-in itself is configured with `inferenceIdpOidc` and `inferenceIdpAuthFlow`.